**Comparison: Three Unreal Files in the Zoom Plugin's Meeting SDK Skill**

Developers who use the Zoom Meeting SDK through its Unreal wrapper will meet three related files in the Zoom plugin. That plugin helps Claude users plan, build and debug Zoom integrations, and Anthropic's `knowledge-work-plugins` GitHub repository holds it in `partner-built/zoom-plugin`. Each file has a different role in the Meeting SDK skill.

| File | Role |
|---|---|
| `references/unreal.md` | Stable pointer for Unreal Meeting SDK wrapper questions |
| `../unreal/SKILL.md` | The place where the pointer says to start |
| `../unreal/references/versioning-and-compatibility.md` | The place to look for known contradictions and lag risks |

The paths that begin with `../` appear as the pointer file writes them, relative to its own location.

The first file is brief and mainly directs traffic. Besides its links, it records the kinds of question that people tend to ask about the wrapper. One kind concerns method availability, specifically what the C++ wrapper offers compared with the Blueprint wrapper. Another concerns mismatches, where wrapper behavior differs from the native platform SDK docs and the developer wants to know why. A third concerns versions, namely how to validate that a wrapper version is compatible with the Unreal Engine version in use.

Whichever of these questions a developer brings, the pointer gives `../unreal/SKILL.md` as the starting file. The third file has a narrower stated purpose. The pointer recommends `versioning-and-compatibility.md` for two named things, the contradictions that are already known and the risks of lag.